**I spent an afternoon on a cost review of our little Claude API side project. The bill is small, and every lever I sized looks pointless. Did I botch the review?**

Probably not. On a small bill, the honest shortlist of cost levers can be empty. A lever belongs on the list only when its potential saving is more than a small fraction of the bill and would repay the paid runs and effort of validating it. With little spend to begin with, it is quite possible that nothing clears that bar.

"Nothing here is worth changing" counts as a successful finding, not a failure. Report it plainly as the outcome of your review.